**Watching Claude's replies while testing a Claude Code channel locally**

During local testing of a two-way Claude Code channel (research preview; an MCP server that pushes events into a session and carries replies out), it helps to see outgoing messages as they happen. The TypeScript `webhook.ts` example makes this possible by broadcasting them as Server-Sent Events (SSE), where a real bridge would POST to a chat platform. The stream is served at `GET /events`, and incoming chat is accepted at `POST /`. With the server on port 8788:

```bash
# Watch replies live
curl -N localhost:8788/events

# Send an inbound message
curl -X POST localhost:8788 -d "build failed on main: https://ci.example.com/run/1234"
```